To upload a resource read from a Model Context Protocol (MCP) server, turn it into a file object with one of the Anthropic SDK's client-side MCP helpers. Ruby does this with `Anthropic::Mcp.resource_to_files(resource)` and Java with `BetaMcp.mcpResourceFiles(resource)`. The PHP call is `BetaMcp::resourceToFile($resource)`, the Go call is `mcp.ResourceToFile(resource)`, the C# call is `BetaMcp.ResourceToFile(resource)`, and the TypeScript call is `mcpResourceToFile(resource)`. Python exposes the conversion as `mcp_resource_to_file(resource)`.